A solo developer sells a tool that drafts real-estate listings with the Claude API. The monthly bill keeps climbing, and she has no test set that scores output quality. Her first instinct is to switch models.

With no eval (a repeatable quality measurement), cost reduction for a Claude app follows a checklist in a set order:

1. Caching
2. Input trim
3. Agent-loop hygiene
4. Output
5. Batch
6. Effort
7. Model

She should start with prompt caching, then cut down what she sends as input, and continue down the list. Her instinct, the model change, sits at the very end. The reason is risk: when nothing measures quality, swapping the model is the riskiest change available, and she could not detect whether the listings got worse. An app that does have an eval follows a different order, in which model and effort are explored early.